In an esports statistics app, the debug panel pairs each lookup with whichever event comes next in the log. Lately a request for one player's match history is followed by a chat message, and the panel displays that as the answer.

The session uses async tools in Claude Managed Agents (beta), which let the agent keep working and respond to messages while its tool calls run. Other events, such as `user.message` or `agent.message`, can come between a call's event and its result event, so position in the stream identifies nothing.

The panel should match each result to its call by ID. It can keep open calls in a table keyed by ID and fill in a row when the result arrives. One slot per call is enough, because a call has at most one result event on the stream of the thread that made it.